**Q: Server tool calls are the expensive part of our requests. How do I keep them from repeating when I retry a refusal on another Claude model?**

Continue the refused answer instead of restarting it. This is part of fallback credit, the Messages API beta `fallback-credit-2026-07-01`, and it applies when the refusal's `stop_details` shows `fallback_has_prefill_claim` as `true`. Take the refused `content`, remove any tool calls that have no result, then trim trailing whitespace. Append what remains to the end of `messages` as a single assistant message, and send the retry with the fallback credit token. The fallback model resumes from that point, and server tools that already ran are not run again.